Ending a streamed Claude API response early can be as simple as leaving the loop that reads it. This example with the Anthropic TypeScript SDK stops after five events:

```typescript
const client = new Anthropic();

const stream = await client.messages.create({
  max_tokens: 1024,
  messages: [{ role: "user", content: "Tell a long story." }],
  model: "claude-opus-5-6",
  stream: true
});

let count = 0;
for await (const messageStreamEvent of stream) {
  console.log(messageStreamEvent.type);
  if (++count === 5) break;
}
```

The `break` cancels the stream. An explicit method call achieves the same cancellation, and its name is `stream.controller.abort()`.